**`pause_turn` plus an unfinished server tool call: what do I send?**

*Claude Messages API, async tools. Got `stop_reason: "pause_turn"` and an `mcp_tool_use` block with no result. My background job just finished too. Next request?*

Put the paused response back in `messages` as the last entry, and add no `user` message after it. The API runs the unfinished call when it receives that request. The same handling applies when the block without a result is a `server_tool_use` block.

Keep your job's outcome for now. That outcome is a late result: the second `tool_result` for a call that you first answered with `status: "running"`. Deliver it after the next response whose `stop_reason` isn't `pause_turn`. If the following response is paused as well, the late result keeps waiting.